Once you have judged three explanations from Claude on a subject in your area of expertise, that evaluation can be turned into a better result. Tell Claude exactly what makes the best one work, describe precisely what is wrong with the weakest one, and collaborate on a new version that fixes the problems you named. This sequence is the feedback and refinement step of Expert Discernment, an exercise in the AI Fluency Framework Foundations course on Claude Academy.